Before shipping his desktop client, a QA engineer named Lukas needs a server that returns unusual results, such as a bare list or a lone number. He had planned to write a throwaway one.

Demo tools for this already exist. To demonstrate Model Context Protocol (MCP) proposal SEP-2106 (created 2026-01-06), which loosened tool schemas toward JSON Schema 2020-12, three tools were added to the `everything` server:

- `get-weather-forecast` returns a raw array of hourly forecasts.
- `find-by-id-or-name` accepts `id` or `name` as input.
- `get-count` returns a raw number.

They are on the branch `olaservo/servers@sep-834-json-schema-2020-12`, published on npm as `@olaservo/mcp-server-everything-sep834@1.1.0-sep834.1`. Lukas can run his client against them to see whether it accepts any JSON value in `structuredContent`, the tool result field, and validates that value against `outputSchema` when one is present, as SEP-2106's migration path asks of clients.